Provisioning a skill for an organization makes that skill available to all users in the organization. It applies to Claude's Team and Enterprise plans. A skill is a directory, built around a skill.md file, that gives Claude specialized knowledge and workflows, and custom skills can capture those specific to an organization. As with any use of skills in Claude, code execution needs to be enabled.